**`hookSpecificOutput.additionalContext`: where the field goes**

`additionalContext`, the Claude Code hook field that adds a string to Claude's context, is returned inside the `hookSpecificOutput` object of the hook's JSON output. It sits next to `hookEventName`, which holds the name of the event. This `PostToolUse` example tells Claude that a file is generated:

```json
{
  "hookSpecificOutput": {
    "hookEventName": "PostToolUse",
    "additionalContext": "This file is generated. Edit src/schema.ts and run `bun generate` instead."
  }
}
```